**Memo: stop polishing the same sentence**

To the team hill-climbing our Claude-powered invoice classifier against its fixed eval:

Our patches keep editing one sentence of the system prompt. Four adjustments apply from the next round.

**Fix causes.** A rephrased line rarely shifts the score by more than the eval's noise. When the analyzer subagent identifies a failure behavior, it should rewrite the prompt section responsible, or add the rule or capability we lack.

**Allow other levers.** The analyzer is not confined to prompt wording. It can propose a better tool description or a changed API parameter. We are still in early rounds, where a round spent discovering which lever has headroom is reasonable.

**Keep vendor names out of the prompt.** One draft listed suppliers from failing train cases. That describes the content of the failures. The behavior is "treats credit notes as invoices," and the prompt should address that. Lifting specific nouns or phrases from train cases overfits, so the train score would rise while the held-out test cases stayed where they are.

**Don't peek at test rows.** Someone suggested sorting all of `trajectory/scores.tsv`, the file that tracks each case's score across rounds, to find stuck cases. Filter it to train rows first. If test-row movement influences which cases we focus on, held-out signal leaks into the proposal, and the test-set gain over baseline is the number we report. The analyzer's prompt also has to forbid any reference to test cases.